**The `project_id` filter**

A `project_id` entry in `filter[]` changes what `GET /v1/organizations/analytics/users` reports: each member's row is limited to their claude.ai chat activity in that project. It cannot be combined with `group_by[]` or with an `rbac_group_id` filter. On these rows every count in `chat_cowork_unified_metrics.sessions` is 0, because sessions are not measured per project. This beta Claude API endpoint, List User Activity, needs a Claude Enterprise plan and a key with `read:analytics`.

```http
GET /v1/organizations/analytics/users?date=2026-03-02&filter[]=project_id:claude_proj_...
```